Ravi manages AWS for a fintech team whose account has Opus enabled, and he isn't sure about Sonnet. He fixed the Opus version for Claude Code on Amazon Bedrock and left the Sonnet one alone:

```bash
export ANTHROPIC_DEFAULT_OPUS_MODEL='us.anthropic.claude-opus-4-8'
```

He now wonders whether side jobs like session title generation, which Claude Code calls background tasks, will reach for a Sonnet model he may not have.

They won't. On the Invoke API, background tasks ordinarily go to the default Sonnet model, unless a primary model has been selected. Setting `ANTHROPIC_DEFAULT_OPUS_MODEL` without `ANTHROPIC_DEFAULT_SONNET_MODEL` counts as such a selection, so background tasks use the selected model. The reason is that an account steering its own Opus may not have the built-in Sonnet model enabled. If Ravi prefers Haiku for these tasks, he sets `ANTHROPIC_DEFAULT_HAIKU_MODEL` to an ID available in his account.